**Per-project chat activity in the Claude API**

An organization that wants to know how much activity each of its chat projects saw on a given day can get that figure from the Claude API's Analytics group. The data is reported per project, covers one day, and arrives with cursor-based pagination. The endpoint that supplies it is named Get Chat Project Usage, and it is called like this:

```http
GET /v1/organizations/analytics/apps/chat/projects
```